Deciding whether a user comment is allowed or disallowed means sorting it into a class, which makes content moderation a classification problem. That framing answers the question of how to check a moderation system built on Claude for accuracy. The same methods used for classification work here too, and Anthropic lays them out in the classification recipe of the Claude Cookbook.